**Q: I saw something called AI Governance Legal listed for Claude. What does it actually do?**

AI Governance Legal is a plugin in the Claude marketplace, and its listing describes four jobs. It triages proposed AI use cases against your registry of use cases. It runs impact assessments across the regulatory regimes that are in scope for you. It reviews vendor AI terms, looking for training-on-data gaps and liability gaps. Finally, it keeps your AI policy current with practice. In daily terms, the plugin deals with new use cases as they are proposed, with the terms your AI vendors offer, and with the policy that should reflect what your organization does.